Files in the `references/` directory of an Agent Skills skill hold extra documentation, and each one should be kept focused. The reason is how agents use them: a reference file is loaded on demand, when a task calls for it. A smaller file therefore takes up less of the agent's context when it is read. Domain-specific files such as `finance.md` and `legal.md` are examples of what the directory can contain.